Picture a self-hosted deployment of the Claude Managed Agents beta where the agent can call a custom tool, but neither the worker nor any client has been set up to handle it. The agent makes the call and gets nothing back, because results come only from a worker or client that serves the tool. The visible outcome is an `idle` session whose stop reason is `requires_action`. After ruling out a pending tool confirmation, the missing piece is serving the custom tool.